Default models, admin controls and the way agents are built all affect a customer's final bill for Claude on AWS, according to Anthropic, and all three are in the customer's hands. The per-token price accounts for only part of the total, with the rest decided by how Claude is set up. Anthropic makes this argument in its description of "Tokenomics on AWS," the October 21, 2026 webinar with AWS on optimizing Claude spend.